"Who closed this ticket, and for whom?" A manager at a landscaping company asks this about a crew-scheduling assistant that forty supervisors share. The developer wonders whether each supervisor needs a separate agent just to keep identities straight.

One agent is enough. In Claude Managed Agents, third-party credentials live in vaults (beta, header `managed-agents-2026-04-01`), where each vault collects the credentials of one end user. The vault reference is a per-session parameter, supplied when the session is created.

That splits the work between two resources. The scheduling product is managed at the level of the `agent` resource, and the supervisors are managed at the level of the `session` resource. When a supervisor starts working, the backend creates a session that references that supervisor's vault by ID. Because the vault is tied to a person, the developer doesn't lose track of which end user the agent acted on behalf of.